Showing that a record of Anthropic employee access to customer data is tamper-logged takes verification through the transparency log's inclusion proof. The Claude API's compliance activity feed (`GET /v1/compliance/activities`) offers a hint for the lookup: an organization-scoped leaf index, supplied if the activity came in through the tamper-evident log. That number is unverified, so merely seeing it proves nothing about inclusion in the log. It is missing for activities that predate transparency-log coverage or fall outside it. On `anthropic_access` activities, the hint is the `transparency_log_leaf_index` field.